A default workspace and a created workspace on Claude Platform follow different rules. Every organization has the default one, and it cannot be renamed, archived, or deleted. The Update Workspace endpoint accepts its ID but rejects a new name for it. It also has no member list, because each member's organization role determines access to it. A workspace that you create can be assigned its own members, service accounts, Developer API keys, and resource limits.